A music-theory tutor relies on a message thread, so its requests normally don't carry the whole history. Around refusals, that shortcut stops working in two places when Resumable Messages (beta on the Claude API, header `resumption-2026-10-08`) is enabled.

The first is a token retry. After a refusal of type `available_on_other_model`, the tutor passes the token in `resumption.token` to another model within 5 minutes. On a message thread, that retry sends the full conversation, either in a new create request or without `thread`.

The second involves server-side fallback. A message thread doesn't store a response from the fallback model. If that response pauses, the tutor resumes it with its token and the full conversation.

Since both cases need every message, the tutor has to be able to assemble the complete lesson history at these points.